**`required` and `enum=` inside a Go `jsonschema:` tag**

`required` makes a parameter mandatory, and each `enum=` entry adds one permitted value. Both are written inside the `jsonschema:` tag of a field on an input struct, which the Claude Go SDK's tool runner (a beta helper for automatic tool execution) reflects on to build the tool's schema. The documented `Unit` field repeats `enum=` to limit its values to `celsius` and `fahrenheit`, and it stays optional because `required` is absent.

```go
Unit string `json:"unit,omitempty" jsonschema:"enum=celsius,enum=fahrenheit,description=Temperature unit"`
```